If you open CloudTrail Event history expecting to see Anthropic reading, writing, or deleting objects in your customer-owned Amazon S3 bucket, you won't find those calls. Event history lists the occasions when Anthropic assumed your IAM roles, but object-level operations count as Amazon S3 data events, which that view omits. For a bucket used with Enterprise Frontier Safeguards (beta), the way to get a record of them is to enable data event logging on the bucket, a feature AWS bills you for.